An inventory planner at a retailer runs a slow Redshift query each morning, and the engineer who supports her wants another system to hear when it is done. The Amazon Redshift Data API can announce that moment. In the reference kept in the redshift plugin of Anthropic's claude-tag-plugins repository, the `ExecuteStatement` action, which submits SQL to run, has a boolean field named `WithEvent`. Setting `WithEvent: true` publishes an EventBridge event when the statement finishes.

The engineer adds the field to the request alongside the connection fields and the SQL:

```json
{
  "ClusterIdentifier": "my-cluster", "Database": "dev", "DbUser": "me",
  "Sql": "...",
  "WithEvent": true
}
```

The call itself returns the statement's `Id`, and the event follows once that statement is finished.